**Q: A couple of my reps already use Claude for call prep and love it. My guess is we've captured all the benefit there is, and getting everyone else on board wouldn't change much. Is that how Anthropic sees it?**

No. In "Building an AI-native revenue organization," published September 15, 2026, Anthropic agrees with the first half of that picture: individual sales reps can save time every day when they hand call prep over to Claude. But it also says that when the whole team adopts Claude, the benefits compound. One challenge Anthropic reports hearing from revenue leaders is that the best sellers build skills and prompts that no one else uses. Its guide of the same name is about rolling Claude out across the entire sales organization.